**Q: I'm working through the Claude Academy MCP course on my lunch breaks and trying to plan ahead. Is there a quiz after every part? How long should I set aside?**

There is only one quiz. The Claude Academy course "Introduction to Model Context Protocol" labels it "Quiz 1 of 1", and its title is "Final assessment on MCP". It is listed at 5 minutes. You reach it right after the lesson "Prompts in the client", which is the last lesson of the "Connecting with MCP clients" part. The quiz is followed by one more lesson, "MCP review". The earlier parts of the outline list lessons only, with no quiz of their own.